# How to turn on maps and image search results for a Claude organization

Maps and image search results are part of Claude's visual and interactive content. Whether an organization has to do anything to get them depends on its plan.

**Step 1: Check the plan.** On a Claude Team plan, both features are enabled by default, so they need no activation. On a Claude Enterprise plan, the default is the opposite: maps and image search results start switched off.

**Step 2: Find someone with the right role (Enterprise).** The roles that can enable these features for an Enterprise organization are Owner and Primary Owner.

**Step 3: Know which outside services are involved.** Once the features are active, on either plan, some data is shared with third-party services. Two providers supply the content:

- Google Maps powers maps and weather content. Data sent to Google is subject to Google's privacy policy.
- Bing Image Search powers image results. Data sent to Bing is subject to Microsoft's privacy policy.

**Step 4: Enable the features (Enterprise).** The Owner or Primary Owner opens Organization settings > Capabilities and turns on maps and image search results there.

Consider two companies that adopt Claude in the same week. The first subscribes to Team and has maps and image results from the start, along with the data sharing that accompanies them. The second subscribes to Enterprise and has neither feature until its Primary Owner or one of its Owners visits Organization settings > Capabilities and enables them.